A platform engineer for a podcast show-notes service automates all infrastructure changes, so he switched on the workspace's safeguards from a script. No prompt about end users ever appeared, and he has no approved profile ID to put in his requests.

His script turned on Enterprise Frontier Safeguards (EFS) with the Admin API on Claude Platform. The service fits the whole-application path, since its answer to the end-user question is No and it holds the key and bucket. With no approved user profile in place, he creates one himself: an `application` user profile, for which he then requests EFS approval. The same step applies to someone who used the Claude Console but wasn't asked about end users. The approval request goes to his Anthropic account team, or to the Anthropic sales team if he has none.